**Got the session's file entries from the beta list call. Which Java method writes one of them to disk?**

Download with `client.files().download(entry.id())`. Watch the namespace in the Anthropic Java SDK: listing a Claude Managed Agents session's files goes through `client.beta().files()`, while the download call sits on `client.files()`. Open the result in try-with-resources so it gets closed, and copy `download.body()` to a path:

```java
import java.nio.file.Files;
import java.nio.file.Path;
import java.nio.file.StandardCopyOption;

var outDir = Files.createDirectories(Path.of("session_files", session.id()));
try (var download = client.files().download(entry.id())) {
    Files.copy(download.body(), outDir.resolve(entry.id()), StandardCopyOption.REPLACE_EXISTING);
}
```

Here `entry` is a downloadable item from the session-scoped list, and `REPLACE_EXISTING` overwrites an earlier copy at that path.